The Chatbase MCP server, Chatbase's official connector for Claude, lists three tools for conversations and three for help desk tickets, along with three general tools named `chatbase_chat`, `chatbase_open_app` and `chatbase_whoami`. Export is off by default in the permissions the user chooses. The conversation and ticket tools are:

```
chatbase_search_conversations
chatbase_export_conversations
chatbase_update_conversation
chatbase_list_tickets
chatbase_create_ticket_message
chatbase_update_ticket
```